**Is there a list of which Claude API error type goes with which HTTP status? I'm writing a switch statement for our client.**

Yes. The Claude API pairs each of these HTTP status codes with a named error type:

| Status | Error type |
| --- | --- |
| 400 | `invalid_request_error` |
| 401 | `authentication_error` |
| 402 | `billing_error` |
| 403 | `permission_error` |
| 404 | `not_found_error` |
| 409 | `conflict_error` |
| 413 | `request_too_large` |
| 429 | `rate_limit_error` |
| 500 | `api_error` |
| 504 | `timeout_error` |
| 529 | `overloaded_error` |

The type appears in the JSON body as `error.type`. Read it alongside the status in your switch, because the pairing isn't exclusive. A `timeout_error` can arrive with a 500, and `invalid_request_error` can accompany 4XX codes missing from this table.